# Worked example: leaving a Claude Max plan bought on iOS

Dana subscribed to Claude Max in Claude for iOS. She has some of this cycle's monthly API credits left, she uses Personal Finance in Claude with two linked banks, and she doesn't plan to return.

**Choosing the platform.** Pro, Max, and Ultra subscriptions can be cancelled at any time, from the platform used to sign up. For Dana, that is Claude for iOS.

**Cancelling.** She opens the app's side menu and taps the gear at the bottom, where her initials could appear instead. She taps "Billing," selects "Manage subscription," and follows the prompts.

**The remaining days.** Max keeps working for her until the current billing period ends, since that is when the cancellation takes effect.

**Her API credits.** Dana wonders about a refund for the unused monthly API credits. None is possible: these credits are included with Max, Ultra, and Team plans and aren't purchased, and they expire at the end of each billing cycle. Cancelling the plan, like getting a refund for it, stops new monthly credits. The ones Dana already has stay usable until they expire, so she can still spend them.

**Her banks.** Personal Finance can't be opened after a paid plan ends, and banks remain linked until the user unlinks them. Because Dana isn't coming back, she unlinks both banks while her Max plan is still active.